**Q: Which numbers get bolded on the S&P Global equity research tear sheet?**

A: Metrics that show a notable inflection, meaning a change in direction or trend. The formatting notes for the equity research template in the S&P Global plugin's tear-sheet skill, found in the anthropics/financial-services repository, say: "Bold any metric showing a notable inflection (growth turning positive, margin expansion/compression)." A Revenue Growth % figure that turns positive would qualify, as would an EBITDA Margin % showing notable expansion or compression. The rule covers both favorable and unfavorable moves, since margin compression is named alongside margin expansion.